A checkout bug is blocking orders on a Friday afternoon, and Dev, the on-call engineer at an online bike shop, already knows the fix is one wrong line. He wonders whether to run it through the guided `/feature-dev` workflow that his team installed in Claude Code.

He should not. The README of the Feature Development Plugin (feature-dev), which Anthropic keeps in its claude-plugins-official repository, lists four kinds of work the plugin is not meant for: single-line bug fixes, trivial changes, well-defined simple tasks, and urgent hotfixes. Dev's case falls under two of them at once. The `/feature-dev` command runs seven phases, including codebase exploration by parallel agents, clarifying questions, architecture design and a quality review, and the README recommends that full workflow for complex features. Dev makes the one-line change without it.